After moving her app's JSON description file to a new folder on her website, Amara finds that users of her podcast-editing tool can no longer connect to Model Context Protocol (MCP) servers. The file loads fine in a browser, but it still names the old address inside.

The file is a Client ID Metadata Document: under MCP authorization (version 2026-07-28), its HTTPS URL serves as the client's identifier. The client MUST ensure that the `client_id` value in the document matches the document's URL exactly, and authorization servers MUST check that match. The document MUST also include at least three properties: `client_id`, `client_name` and `redirect_uris`.

Hosted at `https://app.example.com/oauth/client-metadata.json`, those three look like this:

```json
{
  "client_id": "https://app.example.com/oauth/client-metadata.json",
  "client_name": "Example MCP Client",
  "redirect_uris": ["http://localhost:3000/callback"]
}
```

Amara updates `client_id` to the new address.